Questions such as who works on a given AI topic, who is at a given institution, or who publishes at a given venue are questions about researchers rather than about single papers. Claude can find researchers by any of those three routes (topic, institution or venue) with a connector from the Claude marketplace. That connector, which includes author profiles in its literature search, is named Lacuna Research.